A heating contractor has to turn down an applicant who has more experience than the person he hired, and he is tempted to use a stock line about choosing more experienced candidates. The hiring-screener skill in Anthropic's small-business plugin forbids invented rejection reasons like that one. An invented reason is a lie the candidate can sometimes check, such lies circulate in a mid-size town, and they invite an argument the owner never needed to have.

The skill allows two honest options. One is a true and useful reason, as in its example:

```
"The 608 Universal is what ruled it out for this role. If you get it,
send me a note."
```

The other is no reason at all, delivered kindly. In the skill's words: "Both are honest. The invented middle is not."